# Starting a new app on Claude Opus 5.6 with the /claude-api command

A developer with no existing Claude code can have Claude write the first version. The `/claude-api` command accepts an ordinary sentence:

```text
/claude-api build a small app that uses claude-opus-5-6
```

Claude Opus 5.6 is a sensible target because it is the model to try first for most workloads. Its design centers on agentic coding and knowledge work that runs for a long time: autonomous coding agents that work for hours, refactoring at large scale, complex systems engineering, computer use, and workflows that lean heavily on vision.

Check one account-level condition before the first call. Claude Opus 5.6 runs under 30-day data retention unless your organization is eligible for zero data retention with this model, and an unmet requirement produces a 400 error on the Claude API. If you use zero data retention, or reach Claude through a cloud platform, consult the model-specific data retention requirements beforehand.

When the app borrows prompts written for an earlier model, ask Claude to revise them while you keep the final say:

```text
/claude-api update this project’s prompts for claude-opus-5-6. Only fix behavior that I confirm.
```

The same command handles existing projects too. It can migrate one to `claude-opus-5-6`, or list what would break without editing code.

As for how long the app can depend on the model, Claude Opus 5.6 was released on December 21, 2026, as Active (latest), and it retires no sooner than December 21, 2027.